Designers on a spreadsheet analysis app ask for one icon per kind of item that can appear in Claude's reply. The C# developer had planned to collect the kinds by watching live traffic, which would miss any that hadn't occurred yet.

The full set is fixed in the Anthropic C# SDK. Replies from `client.Beta.Messages.Create` contain `BetaContentBlock` values, a union of 18 variants, each narrowed by a method named `TryPick` plus the variant name:

- `Text`, `Thinking`, `RedactedThinking`
- `ToolUse`, `ServerToolUse`
- `WebSearchToolResult`, `WebFetchToolResult`, `AdvisorToolResult`
- `CodeExecutionToolResult`, `BashCodeExecutionToolResult`, `TextEditorCodeExecutionToolResult`
- `ToolSearchToolResult`
- `McpToolUse`, `McpToolResult`, `McpToolListing`
- `ContainerUpload`, `Compaction`, `Fallback`

Each icon maps to one such check on a block. The compaction icon should appear without the block's content, which can hold secrets:

```csharp
if (block.TryPickCompaction(out BetaCompactionBlock? compaction))
{
    Console.WriteLine($"compacted: {compaction.Content is not null}");
}
```